`created_at`, a field of the `BetaProjectTagValue` object, is the RFC 3339 datetime at which a project tag key first had the value. It counts either way the value could have arrived: by being added to the key's list or by being set on a project. The object is what the Claude Admin API's Add Project Tag Value endpoint returns, as part of the project tags beta for eligible Claude Enterprise organizations.